**What does the app keep after a Google login?**

*Our fleet is half Macs and half Windows laptops. Once somebody finishes signing in with Google in Claude Desktop, what gets saved on the machine? I'm picturing a token lying around in plain text.*

It's saved encrypted. After a successful in-app Google sign-in, Claude Desktop on 3P with Google Cloud's Agent Platform (formerly Vertex AI) stores the user's Google refresh token, the credential that the app later exchanges for short-lived access tokens. The encryption comes from the operating system's secure storage: Keychain on your Macs and DPAPI on your Windows laptops. The app then closes the **Sign in with Google Cloud** page. This applies to the sign-in enabled by setting `inferenceVertexOAuthClientId` and `inferenceVertexOAuthClientSecret` together.